# Worked example: deploying Claude apps gateway to Cloud Run, flag by flag

An engineer has pushed the Claude apps gateway image to Artifact Registry and created a Cloud SQL for PostgreSQL instance with a private IP only. She runs the deploy command from the Google Cloud example, knowing that it is a starting point and not a supported production deployment:

```bash
gcloud run deploy claude-gateway \
  --image="${REGION}-docker.pkg.dev/${PROJECT_ID}/claude-gateway/gateway:<version>" \
  --region="$REGION" \
  --service-account="claude-gateway@${PROJECT_ID}.iam.gserviceaccount.com" \
  --min-instances=1 \
  --max-instances=8 \
  --timeout=3600 \
  --ingress=internal \
  --network="$VPC" --subnet=cc-gateway-subnet --vpc-egress=private-ranges-only \
  --set-secrets=/etc/claude/gateway.yaml=gateway-config:latest,GATEWAY_JWT_SECRET=gateway-jwt-secret:latest,OIDC_CLIENT_SECRET=gateway-oidc-client-secret:latest,GATEWAY_POSTGRES_URL=gateway-postgres-url:latest \
  --no-invoker-iam-check
```

She starts with the networking line. `--network`, `--subnet` and `--vpc-egress=private-ranges-only` together set up Direct VPC egress, which gives the service a direct path to the database's private IP. Calls to Google Cloud's Agent Platform endpoints and to `accounts.google.com` bypass the VPC and go straight to the internet, so she skips Cloud NAT.

Next comes `--max-instances=8`. One gateway instance can hold as many Postgres connections as `store.max_connections` allows, five unless changed. Eight instances at the default come to 40 connections, and a rolling update starts extra instances on top of those. She compares that total with the connections her database has left for the gateway.

The last flag admits unauthenticated requests, which the gateway needs because it handles sign-in itself. `--no-invoker-iam-check` turns the check off, leaves no `allUsers` binding to manage, and works under Domain Restricted Sharing. Had her organization disallowed it, she would have substituted `--allow-unauthenticated`, which gives `allUsers` the `run.invoker` role. In both cases `--ingress` stays set, limiting the service to the corporate network.